**Q: Memory stores plus a self-hosted sandbox in Claude Managed Agents: compatible?**

Yes. A memory store is the Claude Managed Agents (beta) feature that gives an agent persistent memory across sessions. You attach one through the `memory_store` session resource, and stores offer preconditions, versions and redaction. When tools execute in a self-hosted sandbox in your own infrastructure, the SDK worker syncs a local copy of the memory store.

Watch the beta headers if you call the API directly. Memory store endpoints use `agent-memory-2026-07-22`, and sending `managed-agents-2026-04-01` alongside it on a memory store request returns a 400. Attaching a store to a session counts as a session call, so that request still uses `managed-agents-2026-04-01`.